A non-zero `cache_read_input_tokens` on the second and later `advisor_message` entries in `usage.iterations` shows that the advisor model is reusing its earlier prompt. Reuse is possible in the Claude API's beta advisor tool because each consultation by the executor model extends the previous advisor prompt by a single segment. One call stores a cache entry, and the next reads it and pays for the delta only. The setting that turns this on is `caching` on the advisor tool definition.